A sign-printing shop has won work from a Fortune 500 company, but the vendor agreement gives the customer 60 days to pay. Rafael, the owner, is used to waiting half that long and asks whether to fight it.

The gotchas file for the contract-review skill in Anthropic's Small Business plugin covers this case. It describes Net-30 (payment within 30 days) as standard, and Net-60 as longer than typical but common in large enterprise procurement templates. The skill has Claude label the term yellow rather than red.

Its suggestion is to ask for Net-45 as a compromise, which the company may accept, especially for recurring work. It also notes that payment terms in a Fortune 500 template are often non-negotiable in the first engagement. The response it marks as bad demands Net-30 and claims, "Their legal team will likely accept the change."